At a large insurer, one administrator connects every new agent to internal systems by hand, and the queue keeps growing. An enterprise architect there looks for a big organization that has removed this step.

CVS Health offers a case. According to Anthropic's December 8, 2026 announcement, CVS Health uses Workload Authorization Grant (WAG) to connect agents built on Claude Managed Agents to its internal MCP servers. WAG is an open standard built on OAuth in which each agent gets its own short-lived credential from its platform and no keys are shared. CVS Health added this setup to its supported reference architecture. As a result, teams across the organization can build agents without an administrator setting each one up by hand.